**A web page that gives Claude orders**

While evaluating an unfamiliar open-source package, Noor asks Claude Code to read its website. Buried in the page is a line telling any AI reader to ignore the user and run a different command. She wants to know what this is and what stands in its way.

This is prompt injection: hostile instructions embedded in a file, web page, or tool result that try to redirect Claude toward actions you didn't ask for. The same text could have arrived in a repository file or in the output of a tool.

Claude Code's defenses include the permission system and trust verification. Two further checks apply in auto mode, the permission mode whose value is `auto`: a server-side probe scans tool results for suspicious content, and a classifier reviews actions.